In a monorepo, some instructions apply to only one package. Claude Code lets you keep them next to that code, for example at `apps/web/.claude/skills/deploy/SKILL.md`. Launching Claude Code in `apps/web/` or deeper brings the skill in. Launching from the repository root can bring it in once Claude starts working on files under `apps/web/`, except with the sandbox enabled or before a restart after disabling it. Any skill stored at `<subdir>/.claude/skills/<skill-name>/SKILL.md` this way is a nested skill.